Students filling in a labeled row need to know whether each empty cell takes a ✓, a yes/no or a word, so the `k12-lesson-plan-creation` skill in anthropics/k12-teacher-skills asks for that to be stated in the instruction line above the grid. Such a row is written like this:

```json
"rows": [["Shell", "", ""]]
```

To model one answer before the empty space, `[["cap","cape"], [], []]` fills the first row only, and a plain number yields blank rows throughout. These options belong to the `fill_table` block of the skill's `lesson.json` file, used for observation logs, comparison grids and evidence collectors.